Auto mode's classifier in Claude Code reviews a different thing when Code Mode is on. Code Mode is the experimental, off-by-default feature in which Claude writes a piece of JavaScript that makes several tool calls in one step. In that setup, the classifier reviews the code and not each tool call. This is one of the Code Mode limitations that a user should be able to accept before turning the feature on.